**How an MCP server should obtain passwords, API keys and tokens**

An MCP server that needs a password, an API key or a token has two channels, according to the `build-mcp-server` skill in Anthropic's `mcp-server-dev` plugin. One is OAuth. The other, for a local stdio server packaged as an MCPB bundle, is `user_config` with `sensitive: true`. Runtime forms are excluded: the MCP spec says that servers MUST NOT request these secrets via elicitation, the mechanism for prompting the user mid-tool-call.